A developer has the ID of a document that someone attached to a Claude chat, and her script keeps getting back a description of the file when what she wants is the file itself. She has been calling the metadata path of the Claude Compliance API, which returns no content. The download lives one segment further along:

```
GET /v1/compliance/apps/chats/files/{claude_file_id}/content
```

This endpoint downloads the binary content of a file referenced in chat messages. She puts the file's ID in place of `{claude_file_id}` and keeps the `/content` suffix. Without that suffix, the same GET request goes to the metadata endpoint and retrieves information about the file instead of its bytes.